**Reusing one set of Claude Code rules in several projects**

Maintaining rules once and using them in many repositories doesn't require copies. Two conditions apply when the shared files sit outside the working directory, because Claude Code handles them like an external import: you must first approve external imports for the project, and even then rules scoped with a `paths` field don't load. The mechanism is a symlink placed in `.claude/rules/`, created for one file or for a whole folder:

```bash
ln -s ~/company-standards/security.md .claude/rules/security.md
ln -s ~/shared-claude-rules .claude/rules/shared
```